The `/written-consent` skill's consent template, in the corporate-legal plugin of Anthropic's claude-for-legal repository, ends with an execution clause and signature blocks. The clause allows the consent to be executed in one or more counterparts (separately signed copies), each deemed an original and all together forming one instrument, and it deems electronic signatures to be original signatures for all purposes. One block then follows for each required director or committee member:

```
_______________________________
[Director Name]
[Title, if applicable]
Date: _______________
```